Inference hooks file checks (beta, Claude Enterprise) cover files that a member attaches in a claude.ai chat, including a chat in the unified Claude experience, or in a project. They also cover files attached from a connector and stored as files, such as images. Coverage includes Claude Desktop and the mobile apps. A plain text or code file that the app reads itself is an exception, and the new version of projects isn't always checked. An upload type that isn't documented as covered might not be checked.